**The `room` scopes of Zoom Phone**

`phone:write:room`, `phone:read:room`, `phone:update:room` and `phone:delete:room` are the granular OAuth scope stems for Zoom Rooms in Zoom Phone. The granular scopes reference of the partner-built Zoom plugin for Claude lists each only with an `:admin` or `:master` suffix. The write scope covers adding a Zoom Room to Zoom Phone, the read scope covers getting a room under a Zoom Phone license, the update scope covers updating such a room, and the delete scope covers removing a room from a Zoom Phone account.